Sixty customer messages make up the test set for a moving company's quote assistant. To keep things short, the developer shows the dispatcher ten of them, each trimmed to one line, and gets back: "What am I supposed to look for?"

Claude's eval workflow defines an inputs review page for this step, and it works differently. Every input appears, each in full, with its id and tags. All sixty messages go on the page with their complete text.

The page also prints the question the user is answering, for instance whether these messages resemble what real customers send. It states how to answer as well: in chat, by case id. The dispatcher can then write "case 14 and case 37 never happen," and the developer knows exactly which inputs are meant.